**Q: Redesigning while migrating. The Claude Code Migration Kit's bakeoff should still tell me whether my rules are good, yes?**

No, the bakeoff is invalid for redesign migrations. A bakeoff diffs a translation that follows the rulebook against a native one written without knowledge of it. In a redesign, that diff measures your redesign, not your rules. The kit offers a two-part substitute. The first part is adversarial review of the design doc itself, which is what the rulebook becomes in a redesign. The second is disposable full runs: run the whole migration cheaply, review what came out, fix the rules, and throw the run away.